An approver who wants to change how a modernization runs under the code-modernization plugin has to edit `MODERNIZATION_BRIEF.md`, since a chat message carries no weight while an edited criterion does. The build commands are bound by the phase criteria: ticking a box and adding a note are allowed, rewording is not, and any suggested change is left on a `Proposed revision:` line for the approver. Each criterion must be a condition someone can check, like "All P0 rules in Phase 1 proven equivalent" (P0 being the core or costly-if-wrong rules), not a claim like "P0 rules proven". The `modernize-brief` command sets these terms.